Hassan, an employment lawyer, has been handed a task at the edge of his practice, and the legal plugin he uses every day doesn't seem to handle it. He can't tell whether he is using it wrongly or needs a different tool.

The QUICKSTART.md of Claude for Legal, Anthropic's practice-area plugins in the repository anthropics/claude-for-legal, suggests two moves when a plugin doesn't do what the user needs. The first is to look for a better match by running a command from `legal-builder-hub`, the plugin for legal ops staff and people looking for skills:

```
/legal-builder-hub:related-skills-surfacer
```

The second is to open the plugin's README and check the part titled "What this plugin does not do." For Hassan, that means the README of `employment-legal`, where he can see whether his task is listed.